**Q: I have a couple of loans with Bajaj Finance and I keep opening their app just to see what I owe. Can Claude look that up for me instead?**

Yes, through the Bajaj Finance connector, which is listed in the Claude marketplace. A connector links Claude to an outside account, and this one links it to your Bajaj Finance account. Once it is connected, you can check your loans, your dues and your EMI Network Card by asking in plain language, without logging into the Bajaj Finance app or website. EMI stands for equated monthly instalment, the regular payment on a loan. The marketplace listing sums up the connector's purpose as "View your Bajaj Finance loan status, upcoming EMIs, and EMI Card limit".